**The MCP Inspector file store's encryption key: adding, changing, losing**

The encryption key for the MCP Inspector's file secret store can be introduced after the file already exists. A plaintext secrets file is upgraded in place on the next write, so adding a key late is safe. Replacing the key or losing it is a different matter. The Inspector treats a file it can no longer decrypt as empty and will not overwrite it. You have two ways out: put the original key back, or delete the file and type the values in again.